One key win, one area of concern, a headline metric marked up, down or flat against the prior period, and a 2-3 sentence account of how the period went: that is what appears at the top of a marketing report from Anthropic's Marketing plugin. The `performance-report` skill, found in the knowledge-work-plugins GitHub repository, gathers these items under the heading Executive Summary.